**Test plan: delivering late results in an agent loop that uses async tools**

*Scope.* The loop calls `claude-opus-5-6` on the Claude Messages API, declares the `wait` tool, and answers `run_tests` (a 4-minute job) with a running result, which is a `tool_result` with `status: "running"`. Claude picks `wait` only when there is nothing else for it to do or say, so the plan stubs three different responses to the running result.

**Case 1: Claude waits.** This path takes three requests. The first carries the user's task and Claude calls `run_tests`. The second carries the running result, and Claude notes that the tests are running and calls `wait`. The third is sent when the tests finish, and Claude reports which test failed. Assert that the last message of the third request holds both blocks:

```json
{ "role": "user", "content": [
  { "type": "tool_result", "tool_use_id": "toolu_02", "content": "A result arrived." },
  { "type": "tool_result", "tool_use_id": "toolu_01", "content": "227 passed, 1 failed: test_login" }
] }
```

Here `toolu_02` is the `wait` call and `toolu_01` is the `run_tests` call.

**Case 2: Claude calls a different tool.** Assert that the loop answers that call as usual. Finish the stubbed test job, then assert that its outcome travels in the next message that the loop sends.

**Case 3: Claude writes text and calls no tool.** This is valid behavior while a call is running: Claude had something to tell the user and ended its turn. Assert that the loop raises no error and keeps the job alive. Finish the job, then assert that a new `user` message delivers the outcome.

*Failure signal.* A loop that passes only case 1 has assumed that `wait` always follows a running result.